Core helpers are the Level 1 objects in the Zoom Video SDK for Windows that control your own streams, per the singleton-hierarchy guide in the partner-built Zoom plugin (anthropics/knowledge-work-plugins). There are ten, each obtained from the root `IZoomVideoSDK` through its own getter:

```
getVideoHelper()              → IZoomVideoSDKVideoHelper*
getAudioHelper()              → IZoomVideoSDKAudioHelper*
getShareHelper()              → IZoomVideoSDKShareHelper*
getChatHelper()               → IZoomVideoSDKChatHelper*
getUserHelper()               → IZoomVideoSDKUserHelper*
getRecordingHelper()          → IZoomVideoSDKRecordingHelper*
getCmdChannel()               → IZoomVideoSDKCmdChannel*
getLiveStreamHelper()         → IZoomVideoSDKLiveStreamHelper*
getPhoneHelper()              → IZoomVideoSDKPhoneHelper*
getLiveTranscriptionHelper()  → IZoomVideoSDKLiveTranscriptionHelper*
```